**Q: Our owner pushed a skill to everyone in our Claude Team organization. Who signed off on it, and how do I delete it from my list?**

That's an owner-provisioned skill, available on Claude Team and Enterprise plans. Only owners can distribute a skill this way, and they upload it directly through Organization settings > Plugins & skills, so there's no separate approval step. It then shows up in the skills list of everyone in the organization, under Customize > Skills. You can't delete it from your list. As a recipient, your only option is to disable it. Owner-provisioned skills are enabled by default, so toggle it off if you don't want it for your own use.